A team whose pipelines run on GitLab can bring Claude into them through an integration that the team hosts itself. Code Review for Claude Code is built around GitHub pull requests, so the option to look at for GitLab pipelines is a different one: the self-hosted Claude integration for GitLab CI/CD.